Marta, a data analyst, was handed three AWS values by her platform team: a key ID, a secret and a long token. She wants to start a Claude agent from her terminal. The first two fit into curl's `--user` option, but the third has no obvious home, and she has considered tacking it onto the secret.

The token travels in its own header. In the curl example for creating a Claude Managed Agents session on Claude Platform on AWS (the beta endpoint POST `/v1/sessions`), the AWS session token is passed as `x-amz-security-token`, alongside the access key ID and secret access key:

```bash
--aws-sigv4 "aws:amz:$AWS_REGION:aws-external-anthropic" \
--user "$AWS_ACCESS_KEY_ID:$AWS_SECRET_ACCESS_KEY" \
-H "x-amz-security-token: $AWS_SESSION_TOKEN"
```

Marta exports the token as `AWS_SESSION_TOKEN` and leaves `--user` holding only the key ID and secret. The AWS session token is a credential, separate from the Managed Agents session that the request creates.